**`RateLimitedSender` in the Zoom plugin's Windows Video SDK example**

`RateLimitedSender` is a class in the partner-built Zoom plugin's Windows Video SDK example that holds command channel sends under the limit of 60 messages/second. Its `SendWithRateLimit` method checks the time since the last send with `std::chrono::steady_clock`, sleeps for the remainder when under 17 ms have passed, updates `m_lastSend`, and calls `SendToAll` on the example's `CommandHandler` wrapper.

```cpp
class RateLimitedSender {
    std::chrono::steady_clock::time_point m_lastSend;
    static const int MIN_INTERVAL_MS = 17;  // ~60/sec
    
public:
    bool SendWithRateLimit(CommandHandler* handler, const std::wstring& cmd) {
        auto now = std::chrono::steady_clock::now();
        auto elapsed = std::chrono::duration_cast<std::chrono::milliseconds>(
            now - m_lastSend).count();
        
        if (elapsed < MIN_INTERVAL_MS) {
            std::this_thread::sleep_for(
                std::chrono::milliseconds(MIN_INTERVAL_MS - elapsed));
        }
        
        m_lastSend = std::chrono::steady_clock::now();
        return handler->SendToAll(cmd);
    }
};
```